The rollback version for Claude Code's self-hosted Agent Proxy has to be one that Anthropic still offers for download. How you obtain it depends on the platform. On a VM, download that version before you stop the proxy, or use one that is still on the VM. In Kubernetes, a pod downloads the proxy when it starts.